An author who already knows the intended answer can look at a multiple-choice item with two correct choices and see nothing wrong. That blind spot is why one Anthropic skill has Claude check its math items only after the student handout and teacher guide are saved in `$OUTPUT_DIR`, never while items are still being drafted, and why the checks reread each item as text and demand written notes. The checks are the verification gates of k12-check-for-understanding, a skill in the GitHub repository anthropics/k12-teacher-skills.